**Release checklist for a PHP service that sends files to Claude**

Work through these checks before shipping code that uses the Claude Files API through the Anthropic PHP SDK.

- **SDK version.** Confirm 0.43.0 or later. The Files API is out of beta, and that version is the minimum for using `$client->files` with no beta header.
- **Leftover header.** Search the codebase for `files-api-2025-04-14`. Any match is older code that should be moved off the beta header.
- **Handling of `expiresAt`.** This property holds the time at which a file expires. Requests with the old header get it only for files that were given an expiry, whereas header-free requests report `null` for files without one. Make sure code that formats it uses `?->`.
- **Arguments to `file:`.** It takes a `FileParam` or a string. Look for bare `fopen()` handles, which throw a `TypeError`, and for path strings, which are uploaded as the file's contents and never opened.
- **Content block spelling.** A reference to an upload needs block type `document`, source type `file` and the key `fileID`.

A short smoke test exercises the header-free call, the wrapper, a one-day expiry and the block shape:

```php
use Anthropic\Core\FileParam;

$temporary = $client->files->upload(
    file: FileParam::fromString('Smoke test.', 'check.txt', contentType: 'text/plain'),
    expiresInSeconds: 86400,
);
echo $temporary->expiresAt?->format(DATE_ATOM), "\n";

$block = ['type' => 'document', 'source' => ['type' => 'file', 'fileID' => $temporary->id]];
```

The printed time should fall one day after the upload, since 86,400 seconds is 24 hours. A message that includes `$block` has to be sent before then, because references to an expired file fail. The expiry is not a guarantee of deletion.